**Could an environment I added last week break a database restore?**

*Self-hosted Claude Managed Agents on Kubernetes. My backup is older than that environment. After the restore the servers came up ready, yet Helm reported a failure, and I thought ready servers meant the upgrade was done.*

Yes, that timing fits. Ready servers aren't the last step of `helm upgrade`: once they start, a Job compares each environment's key with what the database holds. An environment key that was created after the backup isn't in the restored database, so the Job fails and the Helm command fails with it.

Confirm the cause in that Job's log before changing anything. If it says `Secret {namespace}/{name} records key {key}`, the environment key needs replacing. A different error needs its own fix.